**Briefing: the Featurebase plugin in the Claude marketplace**

Featurebase appears in the Claude marketplace as a plugin, at claude.com/marketplace/plugins/featurebase. Its listing sums up the plugin's purpose in one sentence: "Connect Claude to Featurebase for customer support, feedback, CRM, tickets, and help center workflows."

That description names five kinds of work for which the plugin links Claude to Featurebase:

1. Customer support is the first area named.
2. Feedback comes second.
3. CRM, short for customer relationship management, is third.
4. Tickets are the fourth area.
5. Help center workflows close the list.

Under the heading "What's included," the listing shows a single item. It carries the type label "Connector" and the same name as the plugin, Featurebase, and the address it connects to is `mcp.featurebase.app`. The word Featurebase therefore refers to three things on the page: the service that Claude is connected to, the marketplace plugin, and the one connector packaged inside that plugin.

The listing also has an "Add to Claude" link, which opens in a new tab.